Claude Desktop on third-party (3P) is a deployment mode of the Claude Desktop app in which every model inference request goes to a provider that the organization configures. That provider handles both inference and billing. The supported choices are Google Cloud's Agent Platform, Amazon Bedrock (including Amazon Bedrock Mantle), Microsoft Foundry, Claude Platform on AWS, Claude Models on Google Cloud (Anthropic managed), any compatible LLM gateway that the organization operates, and the Anthropic API used directly.